A research assistant for podcast producers, built on Claude Fable 5.2, runs sessions long enough to need shrinking. Its home-made routine summarizes the old turns, keeps the most recent ones and resends the rewritten history. Earlier reasoning stops being valid each time.

The cause is preserved thinking, the Claude API check that matches each `thinking` block's `signature` against the conversation as it was sent. Client-side compaction rewrites earlier turns, so it counts as an edit.

Server-side options fit better. The API's own threshold compaction and context editing never count as edits. On-demand compaction, which uses the beta `compact-2026-09-04`, is also among the shapes that the check honours. Without that beta, keep-tail or background compaction has no natural append-only form. The compaction documentation at `https://platform.claude.com/docs/en/build-with-claude/compaction` includes pages on on-demand compaction and "Compaction and preserved thinking".